An `edit` tool dedicated to file changes can protect a Claude API agent from stale writes. A stale write is one aimed at a file that was modified after Claude last read it. The `edit` tool can reject the write in that case. Bash offers no equivalent guarantee: edits sent as shell commands reach the harness (the developer's code that handles tool calls) as opaque strings, and bash can't enforce the invariant.